**Connecting Claude to a function in your own codebase**

Say you have a function that looks up an order's shipping status and you want Claude to use it through the Claude API. You write a schema for its inputs and a description of what it does. Claude then requests it with a `tool_use` block, and your application does the remaining work: reading the block, running the function, dealing with any error, and returning a `tool_result`. A tool built this way is a user-defined, or custom, tool.